**I ran `claude --help` and there's no `--channels` flag. Was it removed?**

It wasn't. Channels, which let an MCP server push messages and events into a running Claude Code session, are a research preview feature. During the preview, both `--channels` and `--dangerously-load-development-channels` are left out of the `claude --help` output, and both work anyway. With the Telegram plugin installed, for example, you pass `plugin:telegram@claude-plugins-official` to `--channels` when starting Claude Code.

Preview status also means that the `--channels` syntax and the protocol contract may change based on feedback, which matters if you script around the flag or build your own channel. Issues and feedback go to the Claude Code GitHub repository.